A real estate portal submits a nightly bundle of listing summaries to Claude. The developer's script sleeps for a fixed hour and then assumes that everything is done. On quick nights it wastes time, and on slow nights it moves on too early.

With the Message Batches API, where Claude Platform processes requests asynchronously, the script should ask for the batch's state. In the TypeScript SDK, it calls `retrieve` repeatedly until `processing_status` equals `"ended"`:

```typescript
let batch;
while (true) {
  batch = await client.messages.batches.retrieve(messageBatch.id);
  if (batch.processing_status === "ended") break;
  await new Promise((resolve) => setTimeout(resolve, 60_000));
}
```

Here `client` is an `Anthropic` instance and `messageBatch` is the object returned when the batch was created. This example pauses 60 seconds between checks. Most batches complete within 1 hour, though the maximum is 24 hours, so the loop should be able to run that long.